Eval cases for a Claude Code plugin don't have to be written by hand. Claude can study the plugin, question you about what counts as a good result, suggest triggering and non-triggering prompts, build graders, and try them once to confirm they behave. Each prompt ends up as a case directory under `evals/` that carries the prompt's name. The command is `claude plugin eval init`. From the shell at the plugin root it opens a session that you close with `/exit` or Ctrl+D. In a session already open there, Claude can run it and ask the same questions in that conversation.